# Worked example: auditing an MCP deployment against revision 2026-07-28

A team maintains a Model Context Protocol (MCP) client and a remote server, and wants to know which parts depend on Deprecated features, meaning features that remain in the specification but are scheduled for removal.

**Step 1: list what to look for.** MCP specification revision `2026-07-28` has six Deprecated entries: Roots, Sampling, Logging, Dynamic Client Registration, the Sampling `includeContext` values `"thisServer"` and `"allServers"`, and the HTTP+SSE transport.

**Step 2: search the code.** The team finds no use of Sampling, `includeContext` or Logging. It finds three matches: the server runs on HTTP+SSE, a project directory is supplied through Roots, and the client uses Dynamic Client Registration.

**Step 3: record each earliest removal,** the point at which a feature becomes eligible to be removed.

| Match | Deprecated in | Earliest removal |
| - | - | - |
| HTTP+SSE transport | `2025-03-26` | First revision released on or after 2026-09-03 |
| Roots (SEP-2577) | `2026-07-28` | First revision released on or after 2027-07-28 |
| Dynamic Client Registration (PR #2858) | `2026-07-28` | First revision released on or after 2027-07-28 |

**Step 4: order the work.** HTTP+SSE becomes eligible first, so the move to its replacement, Streamable HTTP, goes to the top of the plan.

**Step 5: choose the other replacements.** Dynamic Client Registration migrates to Client ID Metadata Documents. Roots offers three routes for passing directories or files: tool parameters, resource URIs, or server configuration. The project directory is fixed for this deployment, so the team puts it in server configuration.